One line of stream output equals one event once `ant beta:sessions:events stream` runs with `--format jsonl` and `--transform '{type,text:content.#(type=="text").text,err:error.message}'`. A shell script watching a Claude Managed Agents session (beta) through Anthropic's `ant` CLI can therefore take a line from the descriptor in `$stream`, pull out its `type` with `jq`, and print the `text` field when the type is `agent.message`. The pattern, known as the interactive session loop, requires `jq` and `ant` 2.14.1 or newer:

```sh
while IFS= read -r -u "$stream" event; do
  case $(jq -r .type <<<"$event") in
    agent.message) jq -r '.text // empty' <<<"$event" ;;
    session.status_idle|session.status_terminated) break ;;
  esac
done
```